HIPAA readiness has to stay off for an internal organization, meaning the separate organization for staff use of Claude, if that organization should get Enterprise Frontier Safeguards (EFS, in beta). Turning it on has two consequences. The setting can't be turned off again, and the organization can't get EFS. The guidance applies to companies that offer EFS to their customers and want it for their own staff too.